**Leave a bookmark before you upload**

A manufacturer ships updates to a shop-floor procedures plugin several times a week. After an upload fails, the engineer scrolls a long version history and can't tell where the new entries begin.

For Create a version in the Claude Platform Plugins API, the recovery check starts before the upload. Read the plugin and save its `latest_version_id`. If the upload then returns a `5xx` or no response, list the plugin's versions and consider only those newer than the saved one. That short set is where a stored first attempt would appear.

Without a saved ID there is a fallback: examine the versions created since the first attempt. Either way, each candidate still has to be identified as yours through `created_by`, with `release_notes` added when the key is shared or its ID is unknown.